**Q: I'm new to this. In the Skyline team's setup, what goes in CLAUDE.md and what goes somewhere else?**

Skyline is the MacCoss Lab's open source protein analysis software, and its AI context lives in a repository called pwiz-ai. The CLAUDE.md file at the root of pwiz-ai handles environment setup and points Claude to the relevant documentation. Anthropic's article on the lab suggests thinking of that file as the "lay of the land," not the expertise itself. The expertise lives in skills, an open format for giving agents capabilities and expertise. One example is principal developer Brendan MacLean's debugging skill, which pushes Claude toward root cause analysis before it attempts any fix.